To run a data export, edit retention periods, change sharing settings, or configure geolocation and US-only inference in a Claude Enterprise organization, a member set to "Custom" needs manage-level access to the right admin area. View-level access to that area shows the retention, sharing, and geolocation settings, the export configuration, and the US-only inference setting, but permits no edits. On a custom role's Permissions tab, this area is listed as Privacy.